AskUserQuestion is the tool a Claude Code slash command uses to put a multiple-choice question to the user. The interactive-commands reference in the command-development skill (plugin-dev plugin, anthropics/claude-plugins-official) gives this as a well-built question, with a complete sentence, a readable header and options that describe themselves:

```markdown
Question: "Which database should we use for this project?"
Header: "Database"
Options:
  - PostgreSQL (Relational, ACID compliant, best for complex queries)
  - MongoDB (Document store, flexible schema, best for rapid iteration)
  - Redis (In-memory, fast, best for caching and sessions)
```

Its counterexample shrinks the question to "Database?", abbreviates the header to "DB" and offers "Option 1".